Trying a different model on one run of a Managed Agents (beta) agent does not require updating the agent. The model, system prompt, tools, MCP servers and skills can each be overridden at session create with an effect limited to that session. To do so, `agent` is sent as an object whose `type` is `agent_with_overrides`. A `model` override that omits `effort` runs at that model's default effort level, not at the agent's.

```python
agent={
    "type": "agent_with_overrides",
    "id": "agent_abc123",
    "model": {"id": "claude-opus-5-5"},
}
```